Out at a farm, a junior technician named Kofi stands in front of an irrigation pump that makes a noise he does not recognize. The senior engineer who would know is back at the office. Their company wants an iPhone app that lets her see what he sees.

The iOS Video SDK scenarios in the Zoom plugin, a partner-built plugin in Anthropic's knowledge-work-plugins repository, call this pattern "mobile field diagnostics". It has two parts. The first is sending real-time camera streams to an expert reviewer. The second is metadata tagging on key media events, which the scenario marks as optional.

In Kofi's case, the app would stream his camera live to the engineer, who acts as the reviewer. The team can add tags to important moments in the media if it wants them, or ship without tagging.